User profile ID delivery on the Claude API can't be confirmed from a successful response, since the response doesn't repeat the ID. A code path you missed can leave the ID out, and a proxy or gateway can drop the `anthropic-user-profile-id` header. Logging the ID with each request lets you count end-customer requests that went out without one, but those logs show what you sent, not what arrived.